**The four `vcs.*` attributes in Claude Code telemetry**

`vcs.repository.url.full`, `vcs.owner.name`, `vcs.repository.name` and `vcs.provider.name` are OpenTelemetry attributes that Claude Code v2.1.269 or later derives once per session from the `origin` remote when `OTEL_METRICS_INCLUDE_REPOSITORY=true`.

- `vcs.repository.url.full` holds the browser URL without `.git`, such as `https://github.com/example-org/example-repo`.
- `vcs.owner.name` holds the owner or group path and is omitted when the remote path has a single segment.
- `vcs.repository.name` holds the bare repository name.
- `vcs.provider.name` is `github`, `gitlab`, `bitbucket`, or `gitea` when the host or URL shape is recognized, and is omitted otherwise.